# Questions and answers about the Wonder plugin

**What does Wonder say its users can do with Claude?**
The listing for Wonder, a design plugin in the Claude marketplace, puts it in one sentence: "Generate UI from your code, sync designs and components, and ship faster."

**Does Claude rely on screenshots of a Wonder design?**
Wonder's listing says that it does not. The stated reason is that Wonder is built on real HTML and CSS, which lets Claude work with a design's actual structure and styling.

**Are there tools for images all the same?**
Three tool names refer to images. They are `fetch_image_content`, `fetch_image_description` and `prepare_image_upload`.

**Which tools concern actions?**
Wonder has a pair of them, `list_actions` and `execute_action`.

**Which tools supply context about a design?**
The names containing "design" are `get_design_context` and `get_design_guidelines`. A further context tool is `get_additional_context`.

**What other information tools does Wonder list?**
Three more complete the group of six context and information tools: `get_basic_info`, `get_wonder_info` and `get_skills`. Of all the plugin's tools, `get_wonder_info` is the one whose name includes the product's own name.

**How do the prefixes differ between these groups?**
Every context and information tool begins with `get_`. The image tools use `fetch_` twice and `prepare_` once, and the action tools use `list_` and `execute_`.